Whose task is it to judge whether an outside company's tool server is fit to connect to Claude? It belongs to the user making the connection. That person should examine how the server handles security and what its terms say, do so ahead of connecting, and skip any server that has not earned their trust. Anthropic gives this advice for remote MCP servers, the company-deployed servers that Claude API developers reach through the Anthropic MCP connector API.